Someone verifying Access Transparency events on Claude Platform with the beta transparency log has two questions to answer. Is this particular event at its stated position under a signed checkpoint, the statement committing to the log's contents? An inclusion proof settles that. Did the log only gain entries, with none deleted or edited, between a checkpoint saved earlier and a newer one? That is answered by a consistency proof.